**Q: Our ops team handed me a service account JSON file for Google Cloud. Where do I plug it in so my Node app can call Claude on Vertex AI?**

Pass it through the `googleAuth` option of the `AnthropicVertex` client in `@anthropic-ai/vertex-sdk`, the TypeScript/JavaScript library for Claude on Google Vertex AI. That option customizes authentication and takes a `GoogleAuth` instance imported from `google-auth-library`:

```js
import { AnthropicVertex } from '@anthropic-ai/vertex-sdk';
import { GoogleAuth } from 'google-auth-library';

const client = new AnthropicVertex({
  googleAuth: new GoogleAuth({
    scopes: 'https://www.googleapis.com/auth/cloud-platform',
    keyFile: '/path/to/service-account.json',
  }),
  region: 'global',
  projectId: 'my-project-id',
});
```

The path to your JSON file goes in `keyFile`, which sits beside `scopes` inside the `GoogleAuth` constructor. The `region` and `projectId` options stay at the `AnthropicVertex` level.